The Print on Demand Listings for Etsy plugin for Claude works with a seller's Printify shop in four steps. Claude first reads the product, next researches keywords, and then writes the listing text. The last step, saving that text back to the product in Printify, takes place only once the seller has approved it.